**Q: My rule of thumb has always been 750k words per million tokens. Does it hold for the latest Claude models?**

That figure describes models released before Claude Opus 4.7, which fit about 750k words in 1M tokens. Claude Opus 4.7 introduced the current Claude tokenizer (the component that splits text into tokens), and on it 1M tokens is roughly 555k words, or about 2.5M Unicode characters.

So a 1M-token context window on the current tokenizer holds fewer words than your rule predicts. A 700k-word corpus comes in under 1M tokens by the old ratio but well over it by the new one. All of these numbers are approximations, so leave some margin when you size a request from a word count.